# Troubleshooting: limits and IDs after switching to Claude Sonnet 5.6

**"My batch job was planned around 300k output tokens. Does that carry over to Claude Sonnet 5.6?"**

Do not assume so. The 300k ceiling is a beta capability of the Message Batches API, enabled with the `output-300k-2026-03-24` beta header, and it covers a specific set of models: Claude Opus 5.5, Claude Opus 5, Claude Opus 4.8, Claude Opus 4.7, Claude Opus 4.6, Claude Sonnet 5.5, Claude Sonnet 5, Claude Sonnet 4.6, and Claude Haiku 5.5. Claude Sonnet 5.6 is absent from that set. Its published maximum output is 128K tokens, which is the synchronous Messages API limit.

**"My estimate says 700k words fit in the context window. Is it right?"**

Not for Claude Sonnet 5.6. Its window holds 1M tokens, but the current tokenizer, which arrived with Claude Opus 4.7, packs roughly 555k words (about 2.5M Unicode characters) into that many tokens. The figure of about 750k words per 1M tokens applies to models that predate this tokenizer.

**"I copied my Claude API model ID into Amazon Bedrock code."**

Amazon Bedrock (bedrock-runtime) has its own identifier, `global.anthropic.claude-sonnet-5-6`. The shorter `claude-sonnet-5-6` belongs to the Claude API, Claude Platform on AWS, Microsoft Foundry, and both the Google managed and Anthropic managed forms of Claude Models on Google Cloud.

**"Which inputs and outputs can I use, and how current is the model?"**

Claude Sonnet 5.6 reads text and images and responds in text. October 2026 is both its training data cutoff and its reliable knowledge cutoff, the point up to which its knowledge is most extensive and dependable.